The person who tracks software spending at an agency notices that staff want to run many tasks at once in Claude. She asks whether this raises prices, how fast it uses up the plan's allowance, and where the use will show up.

For the redesigned Claude projects, in beta on Team and Enterprise plans, prices don't change on either plan. A project does use plan limits faster than a single chat does, so she should expect limits to be drawn down more quickly.

Billing depends on where the project was created. A project created from the Chat tab is billed as Cowork, and one created from the Code tab is billed as Claude Code. New projects open from both tabs, but the tab of creation is what sets how use is billed.